Once a weekend hackathon ends, the organizers' teardown script has to clear up what forty teams created. Its author wants a `--mode` flag with the values `archive` and `delete`, and she needs to know which kinds of object can honor both.

In Claude Managed Agents (beta), five resources offer both methods: Environments, Sessions, Vaults, Credentials and Memory Stores. The Python and TypeScript SDKs place them under `client.beta`:

- `environments.archive` and `environments.delete`
- `sessions.archive` and `sessions.delete`
- `vaults.archive` and `vaults.delete`
- `vaults.credentials.archive` and `vaults.credentials.delete`
- `memory_stores.archive` and `memory_stores.delete`

Everything else needs its own branch in the script. Agents and Session Threads can only be archived, and archiving an agent is permanent. Session Resources, Files, Skills and Memories can only be deleted. Memory Versions have neither method and offer `redact`.